**`/workflows`: resuming with `p` in Claude Code**

`/workflows` in Claude Code gained a resume action in version 2.1.345, released December 10, 2026. Pressing `p` there resumes a workflow that failed or that you stopped. Agents in the workflow that had already finished don't run again when it resumes.

```
/workflows
```